`action`, `mode` and `protocol` describe an agent proxy rule on the `ccr_agent_proxy_rule_updated` activity in the Claude Compliance API (`GET /v1/compliance/activities`). An agent proxy rule decides what happens to a session's outbound requests that match it. `action` is "allow", "deny", "require_approval" or "unspecified". `mode` is "disabled", "enforce", "shadow" or "unspecified". `protocol` is "http", "mysql", "postgres", "ssh", "tcp" or "unspecified". All three fields accept "unspecified" as a value.